# Rehearsal review: three slips in a Docker Compose upgrade of self-hosted Claude Managed Agents

This sample review covers a team's practice upgrade of a test stack to 0.20.0.

**Slip 1: the new stack didn't start.** The operator's shell had a umask of `077`, which is stricter than `022`, when the archive was extracted. With a stricter umask, the new stack doesn't start. The fix is to run this before extracting:

```bash
umask 022
```

The archive had also been unpacked into a scratch folder. The new stack runs from wherever the archive was placed, so the location has to be permanent.

**Slip 2: the server picked up the operator's own credentials.** The terminal still exported `ANTHROPIC_API_KEY` from unrelated work. Compose passes that value, along with `ANTHROPIC_BASE_URL` and `ANTHROPIC_AUTH_TOKEN`, to the server, which uses them for model calls. The runbook now opens with:

```bash
unset ANTHROPIC_BASE_URL ANTHROPIC_API_KEY ANTHROPIC_AUTH_TOKEN
```

The same terminal exports `COMPOSE_PROJECT_NAME`, because this stack has a custom project name.

**Slip 3: an old file replaced a new one.** The team had once edited the `docker-compose.yml` shipped in the old archive, and the operator copied it over the new version. That discarded the new release's changes to the file. Such edits have to be repeated by hand in the new files. Files that the team added to the old Compose directory do get copied, with a check that relative paths in its own Compose files still work.

**For the production run.** The upgrade's database schema migration can't be undone. A rollback might mean restoring a backup and losing every later write, so the old archive, images and settings stay in place.